The patch review brief of the Claude Security plugin for Claude Code tells the reviewer that "Only these lines reach the user", referring to the numbered attack-path lines and the closing `PATHS:` count at the end of its reply. As a consequence, the brief requires that each concrete attack path the reply tells of has a numbered line of its own. This includes a `set_aside` path, the kind used for a path that is pre-existing and unrelated to the finding being patched.